**Why the tax-season-organizer skill dates its numbers**

Anthropic's Small Business plugin, published in the GitHub repository anthropics/knowledge-work-plugins, contains a skill called tax-season-organizer. One of the skill's reference files, calculation-assumptions.md, records the math and assumptions behind quarterly estimated tax calculations. Claude is instructed to bring those assumptions into every output so that the owner's accountant can adjust them. The plugin itself does not provide tax advice.

Each rate, bracket, wage base and due date in the file belongs to the 2025 tax year. The file puts the distinction this way: "The math does not go stale; the numbers do." When an owner asks about a different year, Claude is told neither to reuse the 2025 figures quietly nor to invent replacements. It should say that the figures are from 2025, then ask for current numbers or have the owner treat the result as a rough shape for the accountant to fill in.

The due dates show the problem. For the 2025 tax year, the Q1 payment (Jan 1–Mar 31) falls on April 15, 2025, Q2 (Apr 1–May 31) on June 16, 2025, Q3 (Jun 1–Aug 31) on September 15, 2025, and Q4 (Sep 1–Dec 31) on January 15, 2026. Weekends and holidays move these dates by a day or two each year, so the current year's dates should be confirmed and not carried forward.

There is an order of preference for finding newer figures. If a current-year number can be fetched from an authoritative source, meaning IRS.gov or a published IRS revenue procedure, Claude should use it and cite where it came from and the date fetched. Otherwise Claude asks the owner and never guesses, because a bracket table invented from memory looks exactly like a real one on the page.